An investor who needs fund performance figures, accounting data, company financials or investment metrics while working in Claude can reach them through the Carta integration. These four categories are what the Claude marketplace listing for Carta, at claude.com/marketplace/plugins/carta, sets out for investors, and the listing claims that access to them is instant. Carta is described there as a platform for private capital.